Sharing and publishing are two different ways to distribute a skill you created in Claude, both available on Team and Enterprise plans. Sharing gives the skill to specific people or groups (groups on Enterprise only), and control remains with you. It works in both chat and Cowork. Publishing submits the skill to your organization's library so that anyone in the organization can install it, and it hands the skill over to the organization.